**Q: New to Claude Code here. I asked Claude to run my deploy skill and got "Claude couldn't run /deploy. It runs only when you type it at the prompt." Did I do something wrong?**

Asking Claude to run it is what triggered the message. The wording `Claude couldn't run /<name>. It runs only when you type it at the prompt.` means that this skill can be invoked only by you, the user, and not by Claude. A request written in conversation still leaves Claude as the one starting the skill, so it doesn't go through. Type the slash command yourself at the Claude Code prompt:

```
/deploy
```

Replace `deploy` with whatever name appears after the slash in your own message.